**`inferenceModelPricingEnabled` required for the cost estimate (breaking)**

`inferenceModelPricingEnabled` became a requirement for the Usage page cost estimate in Claude Desktop v1.44121.1, released 2026-09-02. The change was marked breaking and applied to third-party (3P) deployments. From that version, `inferenceModelPricingMultiplier` and `inferenceModelPricing` refined the estimate only while `inferenceModelPricingEnabled` was on, and they no longer turned the estimate on by themselves.